**My tool produces a PNG chart, and another one records a WAV clip. How do I get binary media like that into an MCP result?**

Base64-encode the bytes, place them in `data`, and state the format in `mimeType`. The Model Context Protocol (MCP) specification version 2026-07-28 gives image and audio items this same shape, and they differ in their `type` value. For the chart:

```json
{
  "type": "image",
  "data": "base64-encoded-data",
  "mimeType": "image/png"
}
```

For the clip:

```json
{
  "type": "audio",
  "data": "base64-encoded-audio-data",
  "mimeType": "audio/wav"
}
```

Each item belongs in the `content` field of the tool result. The strings shown for `data` are placeholders for your encoded bytes, and both item types accept optional `annotations`.